**Q: The feature I want isn't named as supported or unsupported for Claude on Bedrock mantle. Should I just guess?**

There is a way to confirm it. Find the feature in Claude Platform's Features overview, open that feature's page, and read its Availability section. That section states whether the feature works on the `bedrock-mantle` endpoint used by Claude in Amazon Bedrock.

Watch the naming when you read it. Availability sections refer to this endpoint as "Amazon Bedrock", so that is the label to look for. The supported features usually named for `bedrock-mantle`, such as prompt caching, thinking, and citations, are highlights, so a feature's absence from them does not settle the question.